Showing a quality bar works better than describing it. A user who wants Claude to understand how good a weekly team update needs to be conveys more with one actual update they were happy with than with any written account of their standards. So a request for Claude to create a Claude Skill should include a single good example, pasted in.